A reminder bot at a travel agency messages anyone who seems not to have customized Claude. One agent rewrites his instructions to make the reminders stop, and they keep arriving.

The bot depends on the Compliance API's user preferences endpoint, which is in beta and available only for Claude Enterprise organizations. For some members it withholds instructions, for example after they chose to start fresh in a domain claim (a request to move personal account data into an organization or begin without it). Such members are treated as having no instructions, even if they save new ones later. The default response omits them, and `include_unset=true` lists them with `null` for both `conversation_preferences` and `cowork_global_instructions`.

The response gives no way to tell withheld from unset. A missing member or a `null` is not proof that nothing is saved, so the bot should not base reminders on that signal alone.